"The notebook breaks on chapter four" was all a freelance data analyst had typed into his draft bug report, and he wondered whether that gave the maintainers enough to work with.

The contributing guidelines for the Bedrock edition of Anthropic's Prompt Engineering Interactive Tutorial ask for more. They tell reporters to include as much information as they can, and they call four kinds of detail "incredibly useful": a reproducible test case or series of steps, the version of the project's code being used, any modifications the reporter has made that are relevant to the bug, and anything unusual about the environment or deployment.

So the analyst rewrote his issue. He listed the steps that trigger the failure, noted which version of the code he had, mentioned the cell he had edited, and described an odd setting on his machine.